`$OUTPUT_DIR` works per command in the Claude API's code execution tool. Every call to `bash_code_execution`, the sub-tool that runs shell commands, receives its own new and empty directory under that variable. Once the command completes, files at the directory's top level are captured, and each one shows up as a `file_id` entry in the result's `content` list.

```bash
cp /tmp/report.pdf "$OUTPUT_DIR/"
```

After this command, the result lists a `file_id` for `report.pdf`.